A finance lecturer preparing a class on bond portfolios wants to show students an orderly way to go from a list of holdings to a finished risk report, with the stages in sequence.

The `/review-fi-portfolio` command in the partner-built LSEG Financial Analytics Plugin, in Anthropic's GitHub repository anthropics/financial-services, lays out such a sequence as a seven-step workflow:

1. Gather portfolio holdings from the user.
2. Price all bonds with `bond_price`.
3. Enrich with reference data from `yieldbook_bond_reference`.
4. Project cashflows with `yieldbook_cashflow`.
5. Run scenario analysis with `yieldbook_scenario`.
6. Add curve context from `interest_rate_curve`.
7. Synthesize the report.

The first step collects inputs, the middle five each call one tool, and the last combines the results into a consolidated fixed income portfolio risk and return report.